A lighting-design studio is about to connect its own encryption key to the Claude Platform account behind its quoting assistant. The lead developer expects a single switch after which everything is locked with that key and nothing else changes.

Customer-managed encryption keys (CMEK) on Claude Platform have three kinds of effect, so her plan needs three columns:

- **Encrypted with the customer's key**, such as message content and files.
- **Turned off or changed**, such as **History** and **Share** in the Claude Console Playground.
- **Still encrypted with Anthropic's key**, such as audit logs and data written before the key took effect.

The published list of turned-off or changed features is not exhaustive, so the team should review it before setup. This breakdown applies to Claude Platform. If the studio also uses Claude Enterprise, CMEK coverage for that product is described separately and needs its own check.